**Why a computer on an older Claude Code ignores the Enterprise Admin Console**

A computer can ignore the Enterprise Admin Console even though its managed settings list the organization's ID. One cause is the installed version of Claude Code. If the ID is listed in `allowedAdminConsoleOrgUUIDs`, the setting that admins use when developers need an API key, the version must be 2.1.336 or newer. Older releases skip that setting, which leaves the console without effect on that computer.